**Who keeps the token fresh if I use `token_file` for HashiCorp Vault on self-hosted Claude Managed Agents?**

Another process does, such as Vault Agent. `secret_store.token_file` (`CMA_SECRET_STORE__TOKEN_FILE`) is the path of a file with a Vault token that this other process keeps current, so the method fits when you run something like that.

```yaml
secret_store:
  type: hashicorp_vault
  prefix: agents/
  address: https://vault.example.com
  token_file: /run/vault/token
```

If nothing in your setup maintains such a file, look at the other two login methods, `kubernetes` and `approle`. The server needs exactly one of the three, so remove `token_file` if you switch. These settings apply only when `secret_store.type` is `hashicorp_vault`.